# How to set up a Rust MCP client project

These steps prepare the Rust chatbot client from the Model Context Protocol (MCP) tutorial "Build an MCP client", docs version 2026-07-28. An MCP client connects to an MCP server, lists its tools and runs them on behalf of a model.

**1. Check the prerequisites.** You need Rust and Cargo 1.88 or newer and an Anthropic API key. You also need a server to connect to, which can be a Python server, a Node.js server or an executable.

**2. Create the project.**

```bash
cargo new mcp-client-rust
cd mcp-client-rust
```

The package uses `edition = "2024"` in `Cargo.toml`, and the client code replaces the contents of `src/main.rs`.

**3. Add the Rust MCP SDK.** The project needs only the client half of the `rmcp` crate, running over a child-process stdio transport. Turn the default features off and name three features:

```toml
rmcp = { version = "3.4", features = [
    "client",
    "transport-io",
    "transport-child-process",
], default-features = false }
```

The finished client has further dependencies for HTTP, JSON and async work, which go in the same `[dependencies]` table.

**4. Store the API key.** Get a key from the Claude Console, write it to `.env`, and tell Git to ignore that file:

```bash
echo "ANTHROPIC_API_KEY=your-api-key-goes-here" > .env
echo ".env" >> .gitignore
```

Keep `ANTHROPIC_API_KEY` secure. The `.env` file is one of two ways to supply it: the client loads the file when it exists, and exporting `ANTHROPIC_API_KEY` in the shell works as well.